After part of a conversation has been summarized, check whether the messages that the summary covers are still being sent to the Claude API. Leaving them in the request is a problem on models with preserved thinking, the signature check on replayed `thinking` blocks that Claude Opus 5.5 and Claude Haiku 5.5 apply, among others. When captured requests are compared pair by pair with the Python script `prefix_diff.py`, such unremoved summarized messages produce the `!` chain line, printed as `CHAIN-BREAK`, which denotes a break and not a warning.